**Listing or creating service account members of a workspace in the Claude API**

An Admin API key is not accepted for listing a workspace's service account members or for creating one through the Claude API's beta organization endpoints. Both tasks call for an OAuth access token that carries the `org:admin` scope. With that token, the caller uses this path:

```
/v1/organizations/workspaces/{workspace_id}/service_accounts
```

`GET` on it is List Service Account Workspace Members, and `POST` on it is Create Service Account Workspace Member.